Two years into a project, a structural biologist accepts that the thing he set out to do cannot be done. He is drafting an email to his collaborators that begins with an apology.

Comparable Goal Substitution, Strategy 2 in the Problem Inversion Strategies reference of Anthropic's Bio-Research plugin (scientific-problem-selection skill), is intended for this moment. It applies to existential threats to a project, when the original goal cannot be achieved, and its approach is to achieve a different but equally valuable goal.

The reference pairs this with a mindset shift. It labels "I failed to do X" as the wrong framing and "The world needs Y instead, which I CAN do" as the right one. For the biologist, that means setting the apology aside and identifying a goal of comparable value that he is actually able to reach.